# Questions and answers: edge cases of `wslInheritsWindowsSettings` in Claude Code

`wslInheritsWindowsSettings` is the managed setting that makes Claude Code on WSL read policy from the Windows policy chain. HKLM is the machine-wide registry, which needs admin rights to write, and HKCU is the per-user registry.

**An administrator enabled the key in HKLM. Does HKCU policy now apply on WSL?**
Not by itself. After an admin source turns the chain on, HKCU joins only if HKCU sets `wslInheritsWindowsSettings` to `true` too.

**The Windows managed settings file holds this key and nothing else. Which source supplies policy?**
A lower-priority one. A Windows source containing only this key, whether `true` or `false`, doesn't count as a policy source.

**A deployment tool wrote `"true"` as a quoted string. Is that valid?**
Yes, on Claude Code v2.1.282 or later, where quoted and unquoted `true` and `false` are both read. On those versions `null` removes the key.

**What if the tool wrote something else, such as `"enabled"`?**
On v2.1.282 or later, an admin-controlled Windows source with any other value is treated as a present admin document, and the chain is on. Claude Code skips both `/etc/claude-code` and HKCU, and a startup warning names the key.

**Can Windows affect WSL policy while the chain is off?**
Yes, in two cases on v2.1.282 or later. Claude Code skips `/etc/claude-code` if the HKLM value is too large to read, or if a managed settings file under `C:\Program Files\ClaudeCode\` exists but is unreadable. The state of the chain makes no difference to this skip.